Three AWS values sit in Kofi's shell: an access key ID, a secret access key and a session token. He is editing a support-triage agent's settings with curl and has found a home for the first two, but not the third.

When Kofi calls the Managed Agents Update Deployment endpoint (beta) on Claude Platform on AWS, the session token travels as its own header, `x-amz-security-token`. It is sent in addition to SigV4 signing, which uses the key ID and secret:

```bash
--aws-sigv4 "aws:amz:$AWS_REGION:aws-external-anthropic" \
--user "$AWS_ACCESS_KEY_ID:$AWS_SECRET_ACCESS_KEY" \
-H "x-amz-security-token: $AWS_SESSION_TOKEN"
```

The token is not appended to `--user`; that option holds only the two keys. These lines go on a POST to `https://aws-external-anthropic.$AWS_REGION.api.aws/v1/deployments/$DEPLOYMENT_ID`, where the deployment is the configured agent instance he wants to change.